**Textbook passage: how a Claude agent carries its reasoning through a tool loop**

An inventory agent built on the Messages API may look up stock, consider the result, and then call another tool. Adaptive thinking, requested with `{"type": "adaptive"}`, fits this pattern: it works with a single tool call or with several, and Claude can reason between them. The reasoning carries from one turn to the next only if the application passes the thinking blocks back correctly. When the application returns tool results, those blocks are required.

A response may hold thinking blocks and redacted thinking blocks, which involve summaries and signatures and can arrive by streaming. The reliable habit is to append the whole response content, with every block unchanged, even an empty one. In the Python SDK:

```python
import anthropic

client = anthropic.Anthropic()
messages = [{"role": "user", "content": "Plan a stock count for three aisles."}]

first = client.messages.create(
    model="claude-opus-5-6",
    max_tokens=16000,
    thinking={"type": "adaptive"},
    messages=messages,
)
messages.append({"role": "assistant", "content": first.content})
```

Returning the blocks does not settle the matter alone. Claude Platform applies checks, known as preserved thinking, that determine whether Claude can use blocks from earlier turns. An agent that alters its tools, its system prompt or earlier messages can make later thinking blocks invalid.

Long loops raise a second concern, which is space. Thinking counts against the context window, and earlier blocks count as input. Each Claude model has its own rule for which earlier blocks it keeps, and thinking block clearing frees the space they occupy. A forced tool call or a prefill skips thinking or returns an error.